**Refreshing an existing bucket in place**

An existing Google Cloud bucket for Enterprise Frontier Safeguards (beta) customer-owned storage can be updated from its original folder. First list any new Anthropic accounts alongside the ones you already allowed. Then use **Finish setup** in the Claude Console with your project ID, overwrite the old Terraform file, and run `terraform init` plus your apply command with unchanged values. A plan that fails, destroys, or replaces anything gets a `no` and goes to your Anthropic account team. Otherwise, recheck after 10 minutes. Do this when **Test setup** or activation reports an earlier setup template.